**How does Remember organize older memory, and on what schedule?**

The Remember plugin for Claude Code runs two consolidation steps after Claude Haiku has summarized sessions into daily buffers. The first is hourly compression, which consolidates entries from the same day. The second is daily consolidation, which organizes everything into two kinds of files: "recent" files covering 7 days, and "archive" files holding older material. So a summary of this morning's session is consolidated with today's other entries by the hourly step, then filed by the daily step according to its age.